Proof that agent tools on a self-hosted Claude Managed Agents Compose stack stay off your own machine comes from two matching outputs. One is the Docker listing of sandbox containers:

```bash
docker ps --filter label=cma-server.sandbox
```

The other is what the agent reports when you ask it to run `hostname` with the bash tool. That hostname is the name of the sandbox container that ran the command, and the listing shows the same container. You can recognize it by the prefix `cma-sandbox-`.